Installing the ai-governance-legal plugin does not by itself give a team scheduled AI policy sweeps, because running on a schedule depends on a scheduled-tasks integration that is not included with the plugin. For a weekly cadence, users create a recurring reminder in a scheduler of their own and use it to run `/ai-governance-legal:policy-monitor`. This guidance on recurring runs comes with the policy-monitor skill in Anthropic's claude-for-legal GitHub repository.